**Pausing and archiving a deployment**

Pausing a deployment in Claude Managed Agents (beta) stops new scheduled runs while still allowing manual runs. Archiving the deployment ends its schedule permanently. Neither action affects work in progress: sessions that are already running keep running. Stopping the model response in such a session takes a separate `user.interrupt` event sent to that session.